**Q: What's `mcpdod.sock`? I see it on my Mac but not on my Windows laptop.**

`mcpdod.sock` is the IPC (inter-process communication) socket of `mcpdod`, the background daemon behind the MCP Inspector's mcpdo command in v2. mcpdo commands reach the daemon through this Unix socket, which sits in the daemon directory (by default `~/.mcp-inspector`) with mode `0600`.

It is missing on Windows by design, since the file exists only on macOS and Linux. Windows uses a named pipe, `\\.\pipe\mcp-conn-<hash>`, derived from the daemon directory. No directory permissions surround that pipe, so the bearer token is the guard there. Neither platform opens a TCP port.

On Unix, a socket path longer than the platform limit (about 104 bytes on macOS, 108 on Linux) is refused with an error naming the variable to shorten.